Installing a package or running `npm audit` succeeds in a Claude Cowork task, yet publishing, unpublishing or changing an account fails. That pattern comes from Cowork treating `registry.npmjs.org`, `registry.yarnpkg.com` and `crates.io` as download-only. Publish from a terminal on your own computer instead. Setting **Which sites to allow** to **Any website**, or an organization's **Domain allowlist** to **All domains**, removes the restriction, and it's absent when an organization uses its own model provider. It doesn't act as a security boundary and by itself shouldn't be trusted to keep data in the VM (virtual machine).